**Q: My `read_file` tool only reads, so I figure it doesn't need a size limit. Correct?**

Not correct. The security reference of the `build-mcpb` skill, in Anthropic's `mcp-server-dev` plugin, tells builders of local MCP servers to cap everything, warning that "Claude will happily ask to read a 4GB log file." Its example sets a limit of 1,000,000 bytes. A larger file produces a notice stating its size, followed by only the first `MAX_BYTES` bytes:

```typescript
const MAX_BYTES = 1_000_000;
const buf = await readFile(path);
if (buf.length > MAX_BYTES) {
  return {
    content: [{
      type: "text",
      text: `File is ${buf.length} bytes — too large. Showing first ${MAX_BYTES}:\n\n`
            + buf.subarray(0, MAX_BYTES).toString("utf8"),
    }],
  };
}
```

Directory listings need a cap on entry count, search results need a cap on matches, and anything else unbounded needs one too.